A metric name that ends in an ellipsis in a hillclimb report legend was too long for the narrow space available. Since a metric with no display name falls back to its `id`, a long id can cause this too. The fix is to set `label` on that `Metric` in the hillclimb/v2 `state.json`, staying within 14 characters.

```json
{ "id": "citation_correctness", "label": "Citations", "kind": "binary" }
```